Changing the effort level on a single Claude model already trades cost against eval score without adding any second model. A proposed team of models in a cost-reduction search therefore has to do better than what that dial offers for free. The comparison point is the model×effort frontier, mapped earlier in the search at Step 2, and a multi-model topology that fails to beat it has not cleared the bar.